On Monday, support agent Tomasz posted a question in a Slack channel and Claude answered without being named. On Tuesday he posted a similar question and got silence. He wants to know how to be sure of a reply.

In a channel where Claude Tag, the Claude app for Slack, has been added, an @-mention guarantees a response. Tomasz should write `@Claude` in the message whenever he needs an answer. A message without a mention is a matter of judgment: Claude may respond when it decides a reply is warranted, which explains the difference between his two days. Threads have their own rule. Once a thread is active, Claude follows the replies in that thread. By default, anyone in such a channel can address Claude, although an Owner can narrow that with an access toggle.